**commerce-prompt-caching: counters to chart**

The commerce-prompt-caching skill in Anthropic's commerce-builder plugin names four counters worth charting for a commerce agent, each tracked per config version. They are cache reads as a share of input, `elapsed_ms`, rounds per turn, and blocked `tool_result` events broken down by gate. In the reference agents, `turn_complete` carries both `elapsed_ms` and the turn's summed `usage`.